A freelance copywriter opens Claude Cowork, attaches a client's pitch deck, and asks for voice guidelines. Instead of an analysis, he gets a warning, and he wonders why the deck was not read.

He had not selected a working folder. In Tribe AI's Brand Voice plugin, `/brand-voice:generate-guidelines` has a mandatory first step that comes before reading sources or processing arguments: Claude must check whether a working folder is selected for the session. When none is, the command tells Claude to stop and say: "You don't have a working folder selected. Without one, I can't save guidelines to a file — they'll only exist in this conversation and won't persist to future sessions. Please select a working folder and re-run this command. If you'd like to proceed anyway, let me know." Claude then waits for his confirmation before continuing.